A hostname on the allowlist could resolve to a loopback or link-local address, to one of the machine's own addresses, or to an IP already entered in the `deniedDomains` setting. To stop a permitted name from being aimed at those targets, Anthropic Sandbox Runtime (srt) tests it against a denied set of resolved addresses ahead of any direct dial, a step called the resolved-address check. When traffic exits by way of `parentProxy` or `mitmProxy` instead, the equivalent protection has to come from that hop.